Devon builds Claude Code plugins for a game studio and has one slash command he would like to run on a different model than the one otherwise in use.

A slash command's frontmatter, the YAML settings at the top of its Markdown file, has a `model` field for this purpose. The frontmatter reference in the example-plugin of anthropics/claude-plugins-official says it overrides the model, and gives "haiku", "sonnet" and "opus" as example values. Devon adds the field next to the others:

```yaml
---
description: Short description for /help
model: haiku
---
```

The plugin's own example command, `commands/example-command.md`, does not set `model`; it lists the field only in its reference of supported options, alongside `description`, `argument-hint` and `allowed-tools`.